A config file that records Agent Skill versions as epoch-microsecond strings needs new values when its application leaves the Claude API's `skills-2025-10-02` beta. To stay on one exact version, save that version's `id`, which has the form `skver_...`. To follow whatever was uploaded most recently, save `latest`, bearing in mind that a new upload then changes what requests run. Messages requests take either value, and Anthropic Skills can also be referenced by catalog version. The value goes in the reference's `version` field, shown here in Python:

```python
{"type": "custom", "skill_id": "skill_01AbCdEfGhIjKlMnOpQrStUv", "version": "latest"}
```